**A deploy shortcut that now needs a script**

Kwame's team types `/deploy` in Claude Code, backed by a single file, `.claude/commands/deploy.md`. He has written a helper script for the rollout and wants it to travel with those instructions, without retraining everyone on a new command name.

A custom command that needs more than one file should be converted to a skill, which can include supporting files such as scripts. Kwame moves the command file into a skill folder and renames it `SKILL.md`:

```bash
mkdir -p .claude/skills/deploy
mv .claude/commands/deploy.md .claude/skills/deploy/SKILL.md
```

In Claude Code, the skill's folder name becomes the command. Because the folder is called `deploy`, the team still types `/deploy`, and Kwame can now add his script to the skill as a supporting file.